The test-failures triage reference in Anthropic's On-Call Kit, `skills/triage/references/test-failures.md`, is divided into five sections. In order, they are Symptoms, First checks, Correlation table, Known causes and Escalation. The file is a worked example filled with fictional content, and the Mine phase of `oncall-setup` drafts a team's real reference files in this same structure from that team's own incident history.